The `smb-onboard` skill, part of Anthropic's Small Business plugin in the anthropics/knowledge-work-plugins GitHub repository, has an onboarding checklist that sets out seven interview questions for the business owner. In order, they cover industry and business type, team size, the top three headaches, tools already in use, preferred cadence, website and brand look, and output format. The cadence question asks whether Claude should check in daily, weekly, or only when the owner asks.